After a pilot ended, a developer at a drone-mapping company deleted the Slack workspace block from Terraform and applied the change, expecting Claude to go quiet. It kept answering in the survey channels.

This is how Anthropic's Terraform provider treats workspaces in Claude Tag (Claude in Slack, a beta API open only to Claude Enterprise organizations). Destroying the `anthropic_beta_claude_tag_slack_workspace` resource keeps the workspace and its settings, so a stored `enabled = true` stays in effect. To change a workspace setting through Terraform, the developer edits `settings` on the resource and applies.

Channels behave differently, and the two shouldn't be confused. Destroying an `anthropic_beta_claude_tag_slack_channel` resource removes the channel from Claude Tag and deletes its settings, sessions and memory for good.